**My batch post-processing treats `succeeded` as "has an answer". A teammate says that's unsafe. Who's right?**

Your teammate is. In Claude API batch results, a request that the model refused still has the result type `succeeded`. That is why a batch can report no errors at all while some of its results contain no answer. The result type alone can't separate answers from refusals, so add a second check: for every succeeded result, look at `stop_reason`, and treat the value `refusal` as a declined request. Collect those refused requests and resend them rather than passing them downstream as finished work.